Counsel reading a litigation briefing from Anthropic's claude-for-legal repository first meet a one-paragraph summary, which identifies the pivot fact when one is on record. Recent changes follow, and then what's next: the immediate deadline, milestones coming up and decisions still pending. The remaining parts cover exposure, internal owners, a risk re-assessment check, open questions and a closing part titled "For the conversation". These eight sections form the body of the template used by the litigation-legal plugin's `matter-briefing` skill.